A developer at a logistics firm has built a convenience class on top of one part of the Claude API and wants to contribute it to the Anthropic SDK for TypeScript. Two questions stop him: where will users import the class from, and in what order should the arguments go?

The repository's CLAUDE.md answers both under code organization. Helper classes are re-exported from the resource that creates them, so his class should be re-exported from the resource that produces it.

For the arguments, a helper follows the pattern of the SDK's generated methods, the ones written by the generator and not by hand. Like those methods, a helper takes the resource ID as its first argument. His draft had the ID after an options object, so he moves it to the front before opening the pull request.